**I figured a self-hosted Claude Managed Agents server inside our network can reach whatever resolves there. Is that true for Git?**

It isn't. For a Git host, the server connects only to public addresses unless you mark the hostname as private. You do that in `git.private_hostnames`, which lists those hostnames from `git.allowed_hostnames` that resolve to a private address. An internal host therefore appears in both settings.

Write the private entry without a port: `git.example.com:8443` in the allowlist pairs with `git.example.com` in the private list. The setting is file-only, so it goes in `compose.config.yaml` on Docker Compose or in the server Helm chart's `server.config` value on Kubernetes. It has no default.